Typed methods in the Anthropic Go SDK stop at the documented Claude API, but the library does not. Undocumented parameters, response properties and endpoints can all still be used from Go. For an endpoint with no typed method, there is no need to give up the configured client: its `RequestOptions`, such as retries, are honored by the generic verb methods, including `client.Get` and `client.Post`.

```go
var params map[string]any
var result *http.Response
err := client.Post(context.Background(), "/unspecified", params, &result)
if err != nil {
	panic(err)
}
```